On a 403 Forbidden, a Compliance API client should stop and examine the key before resending. Two fixes are typical: create a key that carries the missing scope, or switch to the right key type. Deletes add another possibility. When the 403 comes from a project delete or a file delete, organization settings may have refused the delete, so that cause should be checked as well.